**Supporting older and newer models in one handler**

An application calls both Claude 4.5 and an earlier Claude model through the Messages API, and it wants each to report when the context window limit ended a response. Requests to Claude 4.5 or any later model can already come back with the stop reason `model_context_window_exceeded`. For the earlier model, the stop reason has to be switched on, and the switch is the beta header named `model-context-window-exceeded-2025-08-26`.